# Worked example: reading a `mouse_move` block

This example takes apart one tool-use block from the computer toolset of the Claude API's beta Messages API. The block's type is `BetaComputerMouseMoveToolUseBlock`, and the `id` and pixel values are illustrative.

```json
{
  "type": "tool_use",
  "id": "hover_01",
  "input": {
    "coordinate": [640, 120]
  },
  "name": "mouse_move",
  "toolset_name": "computer"
}
```

Start with the outer fields, which this block shares with the toolset's other mouse blocks, such as `BetaComputerLeftClickToolUseBlock` and `BetaComputerMiddleClickToolUseBlock`. The `type` is `"tool_use"`, which is also the default. The string `hover_01` is a valid `id` because it matches `^[a-zA-Z0-9_-]+$`. The `toolset_name` is `"computer"`, and `name` picks out the action. No `caller` appears, which is allowed because that field is optional.

Now look at `input`, a `BetaComputerMouseMoveInput`. Its `coordinate` field is an array of numbers with minItems 2 and maxItems 2, so it holds exactly two values in the order (x, y). The first counts pixels from the left edge and the second counts pixels from the top edge. Here the cursor goes to the point 640 pixels from the left and 120 pixels from the top. An array such as `[640]` or `[640, 120, 0]` would break the length constraint.

Finally, consider whether `mouse_move` is the right action. It moves the cursor to the given pixel coordinate, and its description says to use it only to hover without clicking. If the intent were to click at (640, 120), the description says to use a click action directly.